**Claude Code v2.1.248: opening a cleaned-up background session**

Version 2.1.248 marks a change in how Claude Code treats a background session row whose saved conversation transcript cleanup has removed. Before v2.1.248, opening such a row re-ran the session's original prompt, which pulled a weeks-old task back into the foreground. From v2.1.248, Claude Code refuses with `This session's saved conversation is no longer on disk`, and running the original prompt again requires `claude respawn <id>`.